**Q: One of my targets just got a new owner, and another has been leaving bad reviews for its current vendor. How would the lead-finder skill in Anthropic's Small Business plugin rate those?**

Both earn a signal score of 8 out of 10. Signal is the skill's measure of evidence that something is happening at a company right now, and three kinds of trigger share that score.

A leadership or ownership change gets 8 because new decision-makers re-evaluate vendors. Funding, an acquisition or a major contract won gets 8 because it brings money and new needs at once. Recent poor reviews of the company's current provider also get 8, since they show active dissatisfaction, which the skill's scoring guide calls usually the warmest signal available.